**Exact steps for a throwaway local worker, please**

*I have my bootstrap output for self-hosted Claude Managed Agents. Just paste it all into my current terminal?*

Use a new shell where `ANTHROPIC_API_KEY` isn't set, which keeps the server API key out of the worker's variables. Run the three `export` lines that `cma-server-admin bootstrap` printed. Skip the printed start command and run these instead:

```bash
mkdir -p "$HOME/cma-workspace" "$HOME/.config/cma"
cat > "$HOME/.config/cma/worker.inputrc" <<'EOF'
$include /etc/inputrc
set disable-completion on
EOF
histchars= HISTFILE=/dev/null INPUTRC="$HOME/.config/cma/worker.inputrc" \
  ant beta:worker poll --workdir "$HOME/cma-workspace"
```

The `mkdir` line matters because the worker doesn't create its working directory. The agent's commands can read everything that you can, so prefer a disposable machine, and use this worker for local experiments only.